An old vault from a finished project is sitting in a nonprofit's Azure subscription. The developer of its Claude-based grant-proposal drafter hopes to reuse it for the organization's own encryption key, but has no idea how it was configured.

Before creating a key for customer-managed encryption keys (CMEK) with Azure Key Vault, inspect the vault in the Azure CLI or Cloud Shell:

```bash
az keyvault show --name <your-vault-name> \
  --query "{sku:properties.sku.name, rbac:properties.enableRbacAuthorization, purge:properties.enablePurgeProtection, pub:properties.publicNetworkAccess, net:properties.networkAcls.defaultAction, ipRules:properties.networkAcls.ipRules, uri:properties.vaultUri, tenantId:properties.tenantId}"
```

In the output, `rbac` (from `enableRbacAuthorization`) must be `true`. So must `purge` (from `enablePurgeProtection`). If `purge` shows `false` or `null`, turn on purge protection first, knowing that it can't be turned off again. That matters for a reused vault, since the change is permanent.

Finally, copy `uri` (the `vaultUri` property) and `tenantId`, which are needed when the key is added in Claude.